**Q: Which hurts more with customers already linked through Linked billing: selecting a different operator service account, or archiving the current one?**

Archiving does. The operator service account is the one account in your Claude organization that can bill linked customers in the Linked billing beta. If you archive it, all billing as your app stops. If you instead change the app to a different operator, the damage is narrower: customers' OAuth tokens stop billing. In both cases `auth.claude.com` refuses every refresh of a working token with `unauthorized_client`. Settle on the account before customers link, and treat either action as disruptive afterward.